**Recovering a draft you just wiped in Claude Code**

A half-written prompt that vanished because you pressed `Ctrl+C` in Claude Code can be recovered on the spot. Leave the prompt empty and press the `Up` arrow a single time, and the draft returns. The condition is that this happens right after clearing, before anything else is in the prompt, and that the installed version is Claude Code v2.1.288 or newer.